The GitHub repository anthropics/skills holds Anthropic's implementation of skills for Claude. A skill is a folder of instructions, scripts and resources that Claude loads dynamically for a specialized task. A note at the top of the repository's README separates this implementation from the Agent Skills standard and sends readers who want information about the standard to agentskills.io.